Two models share one session in Anthropic's road trip planner quickstart (anthropics/claude-quickstarts): drafting happens on `claude-sonnet-5` and the review on `claude-opus-5`. The link between them is a file path in the planner's configuration, `agents/roadtrip-planner.md`:

```yaml
multiagent:
  type: coordinator
  agents:
    - ./plan-reviewer.md
```

The path names the "Plan reviewer" agent, so the reviewer has to exist before the "Road trip planner" can reference it. The tool that creates it first and sends `{type: agent, id, version}` in place of the path is `ant apply`.